**Running a synced skill whose name is taken**

A skill downloaded from a claude.ai account can share its name with another Claude Code command, and it remains reachable in that case. The user opens `/skills` in the terminal, finds the skill's row labeled `claude.ai sync`, notes the full name shown there, and types it after a `/`. For Anthropic's `pdf` skill, the resulting command is:

```text
/anthropic-skills:pdf
```